**Is it one tunnel per MCP server in Claude Enterprise? We have a dozen servers, and I'm dreading a dozen deployments.**

No. A running Claude Enterprise MCP tunnel can serve more MCP servers. For each one, you add a route (a mapping from a name to the server's internal URL) to the tunnel stack, and an Owner or Primary Owner adds a custom connector in claude.ai. A server that already has a route needs only the connector.

Twelve servers fit within the bounds: the stack needs at least one route, and the ceiling is 100. Going over is not a partial failure. With more than 100 routes the tunnel client can't connect, and none of its routes work, including those that were fine before.